**Plain text or numbered text in a file result?**

An application returning file contents to Claude through the Claude Messages API chooses how to format them. It may send a line as `def is_prime(n):` or as `1: def is_prime(n):`, since numbering is optional. The choice matters when Claude needs to examine a particular section or add content at an exact spot, where the numbered form is essential to success. Those operations use the `view_range` parameter of `view` and the `insert_line` parameter of `insert` in the text editor tool, `str_replace_based_edit_tool`.